A property manager keeps the logins for dozens of vendor and utility websites in a password manager. He wonders whether his AI agent could use those saved logins to get into the sites and finish tasks there. For Claude Duet, Anthropic's app in which Claude works as a proactive agent with its own browser, this was announced as a future ability. Anthropic's article introducing Claude Duet described as "coming soon" the ability to sign in to sites with logins the user has saved in 1Password. The ability carries a condition: Claude Duet will be able to do this with the user's permission. The announcement names 1Password specifically and gives no release date, so at the time of the article the property manager could not yet rely on it.